**Q: I'm new to equity research and assumed I'd have to paste in the analyst estimates myself before using Anthropic's earnings-preview skill. Is that how it starts?**

No. The first step of the earnings-preview skill, found in the `anthropics/financial-services` GitHub repository, tells Claude to pull consensus estimates via web search. Consensus estimates are analysts' collective expectations, and the skill names revenue, EPS (earnings per share) and key segment metrics as the ones to collect. This step, called Gather Context, has three other tasks. Claude is to identify the company and the reporting quarter, find the earnings date and time (pre-market vs. after-hours), and review the company's prior quarter earnings call for any guidance or commentary.